**Why a relayed Bash prompt may say only "Run shell command"**

A remote approver who sees nothing but "Run shell command" cannot tell which command Claude Code is about to execute. That constant is what the `description` field contains for a `Bash` call when the model supplies no description. The real arguments travel in a separate field, so a channel server doing permission relay should show that field too when space allows, treating its text as untrusted. The field is `input_preview`. Channels, MCP servers that connect outside systems to a session, are a research preview that Team and Enterprise organizations have to turn on.